# Worked Example: Reading One WorkspaceRateLimit Entry

An administrator calls the Claude API's List Workspace Rate Limits endpoint with `include_inherited=true` and looks at one element of the `data` array. The numbers and IDs below are placeholders chosen for illustration.

```json
{
  "type": "workspace_rate_limit",
  "group": {"id": "id", "display_name": "display_name", "type": "model_group"},
  "limits": [
    {"type": "requests_per_minute", "value": 200, "org_limit": 1000,
     "source": {"type": "workspace"}},
    {"type": "input_tokens_per_minute_cache_aware", "value": 50000, "org_limit": 50000,
     "source": {"type": "organization"}}
  ],
  "models": ["string"],
  "rate_limit_id": "rate_limit_id",
  "workspace_id": "workspace_id"
}
```

**The outer object.** It stands for one rate-limit group. With `include_inherited` set to `true`, `data` has one such object per group that the workspace can see and that has organization-level limits. Without it, only groups with at least one workspace-level override get an object. The fields are `type`, which is always `workspace_rate_limit`, plus `group`, `limits`, `models`, `rate_limit_id` and `workspace_id`.

**The two IDs.** `workspace_id` identifies the Workspace that the entry applies to. `rate_limit_id` points to the organization's RateLimit entry by its `id`.

**The first limit.** Every item in `limits` has four fields: `type`, `value`, `org_limit` and `source`. Here `type` names the limiter `requests_per_minute`. Since `source.type` is `workspace`, the `value` of 200 is the workspace's override. The `org_limit` of 1000 is the organization's figure for that same limiter type and is shown for reference.

**The second limit.** For `input_tokens_per_minute_cache_aware`, `source.type` is `organization`. The workspace takes the organization's value, which is why `value` and `org_limit` are both 50000.

**A case not shown.** `org_limit` is `null` when the organization has no limit configured for the limiter type in question.